Get Connector, the Claude API endpoint that retrieves one Connector by ID, can be called with curl:

```bash
curl https://api.anthropic.com/v1/organizations/connectors/$CONNECTOR_ID \
    -H 'anthropic-version: 2026-10-21' \
    -H 'anthropic-beta: ce-connectors-2026-09-16' \
    -H "Authorization: Bearer $ANTHROPIC_API_KEY"
```

`$CONNECTOR_ID` holds the Connector's `mcpsrv_`-prefixed ID, and the key is sent as a Bearer token. Omitting the `anthropic-beta` header returns `404`. The beta Connectors API is available to Claude Enterprise organizations only, not to Claude Platform (Claude Console) organizations or organizations with HIPAA readiness enabled.